The LegalZoom connector for Claude includes a path to attorneys. Its Claude marketplace listing says that when matters require professional expertise, users "will be routed directly into LegalZoom's network of vetted attorneys for timely, jurisdiction-specific guidance." The routing is tied to that condition, namely that the matter calls for a professional. The listing describes the range of subjects as running from contract questions to small business matters.